One reminder on the first of each month is all that a subtitle-cleanup tool's developer keeps: "balance and limit both reset today." Yet on the first, the included Claude API credits in his Claude Console organization are as low as the day before. His Claude Max plan bills on the 9th.

He is tracking two clocks as one. The organization's monthly spend cap resets on the first of each calendar month. API credits from a Max, Ultra, or Team plan refresh on the plan's billing cycle instead, or monthly for annual plans, arriving shortly after the plan payment is processed.

His calendar therefore needs two entries. The first marks the spend cap reset, and the 9th marks the new $100 USD credit. Unused credits expire at the end of the billing cycle, and the Console Billing page lists the expiry date under **Promotional credits**.